"AI is a tool to facilitate the distribution of that expertise through our software." The expertise in question comes from specialists across many domains who produce content and workflows, and the company pairs that real human knowledge with advanced technology. The speaker is Joel Hron, CTO at Thomson Reuters, quoted in Anthropic's case study about how Thomson Reuters uses Claude in Amazon Bedrock.